`anthropic-efs-ingest` is an example of a fixed IAM role name from an earlier setup file for customer-owned storage on Amazon S3 in Enterprise Frontier Safeguards (beta). The file that the Claude Console gives for new buckets creates seven roles instead. If your setup has fixed role names and passed **Test setup**, the Console's check of the setup, leave it and its storage destination as they are. Applying a seven-role file in that setup's Terraform folder deletes the fixed-name roles and cuts off Anthropic's access.